`anthropic.BetaMessageNewParams` carries everything a Go call needs to use the Claude API's advisor tool (beta). The struct is passed to `client.Beta.Messages.New`. Its outer `Model` sets the executor, the top-level model of the request, and the `Model` nested in the tool sets the advisor. The advisor must be >= the executor; invalid pairs return 400.

```go
response, err := client.Beta.Messages.New(ctx, anthropic.BetaMessageNewParams{
    Model:     "claude-sonnet-5-6", // executor
    MaxTokens: 4096,
    Tools: []anthropic.BetaToolUnionParam{
        {OfAdvisorTool20260301: &anthropic.BetaAdvisorTool20260301Param{
            Model: "claude-opus-5-6", // advisor
        }},
    },
    Messages: []anthropic.BetaMessageParam{ /* ... */ },
    Betas:    []anthropic.AnthropicBeta{anthropic.AnthropicBetaAdvisorTool2026_03_01},
})
```